**Private submodules and git dependencies without a credential**

A private submodule, a git-fetched package dependency, or a plugin marketplace in a separate repository may have no credential inside a session on a Claude Code self-hosted runner, even though it shares a git host with the session's repositories. The remedy is for the session's creator to include all required repositories when creating the session. Owners of cloud scheduled tasks do the same on the task, because every run is a session carrying the task's repositories. The cause is the Anthropic git proxy, whose credentials cover session repositories only. Self-hosted environments are a public beta on Team and Enterprise plans.